**We have a Python worker and a Node/TypeScript API, both calling Claude Opus 4.6 on Amazon Bedrock. What install lines go in the two Dockerfiles?**

Use the version-limited forms. Python:

```bash
pip install -U "anthropic[bedrock]<2"
```

TypeScript:

```bash
npm install @anthropic-ai/bedrock-sdk@0
```

Both lines install the last major Anthropic SDK version from before API version `2026-10-21`. That matters because the latest SDK sends `2026-10-21` by default, and Claude models numbered 4.6 or lower on the `bedrock-runtime` endpoint don't support it on Bedrock, so their requests can return a 400 error. Keep the `<2` and the `@0` in place, since they stop an image rebuild from upgrading to the next major version.